A dance studio owner, Camille, asks for a job post for a front-desk coordinator but hasn't settled on pay. She wonders whether Claude will fill in a plausible figure. Under the job-post-builder skill in Anthropic's Small Business plugin, it is told not to. The skill's Job Post Structure Guide treats Compensation + Benefits as a conditional section: if the user doesn't provide compensation, Claude is to omit the section entirely, and the guide adds, "don't invent a range."

Once Camille does supply the details, the section has a set shape. It lists the salary range, equity if applicable, and 3–5 standout benefits. It is the sixth of the guide's seven recommended sections, placed after What We're Looking For and before How to Apply.